`TxnDate`, `TxnType` and `Amount` are three key fields of the QuickBooks transaction register, the line-item list used by the month-end-prep skill in Anthropic's small-business plugin. According to the skill's QuickBooks reference, `TxnDate` holds the transaction date and not the posting date. `TxnType` holds the kind of transaction, such as Invoice, Payment, Expense or Deposit. `Amount` is positive for income and negative for an expense, a sign convention that the reference says holds in most QuickBooks exports.